An operations director at a manufacturing firm can spare only minutes a week for writing, and he wants to know how much time an interview-based AI tool could really save him.

Anthropic's case study on Pressmaster, a startup using the Claude Platform for thought leadership content, reports a reduction in content production time of 90%+. The work that a traditional engagement spread over one to three weeks now comes out of one interview session lasting 10 minutes. That session yields long-form pieces along with native content, written for each of several channels. Raoul Plickat, Pressmaster's CEO and co-founder, estimated the saving at well over 90 percent. The time drops because the person supplies the thinking in a short conversation, and the system takes over generating and adapting the pieces.